**Q: I thought the only validation on replayed Claude thinking blocks was "did the history change?" Is that the whole story?**

That question is the prefix check, and it is one of two. The prefix check of preserved thinking asks whether the conversation before a replayed `thinking` block is unchanged. The Claude API reaches it only after the model check, which asks whether the model you are calling reads blocks from the model that produced this one. Both checks share the same response, so when reasoning goes missing in a conversation that uses more than one model, either could be the cause. They differ in strictness: `prefix_mismatch_behavior` set to `"error"` makes edits loud, while the model check has no error setting and, as of 2026-09-03, drops an unreadable block.